The Blender connector has Claude operate on the open scene through Blender's Python API instead of editing the .blend file directly. Whatever Claude changes, such as renamed objects or removed data, applies to your current Blender session. Those changes are written to disk when you save in Blender. The connector runs with Claude Desktop and Blender on the same machine.